**Participant objects from `client.getAllUser()` (Zoom Video SDK for Web)**

`client.getAllUser()` returns the participants of a Zoom Video SDK for Web session, one object per person. `userId` is the unique user ID and `displayName` is the user's display name. Two booleans describe media state: `bVideoOn` tells whether video is enabled, and `muted` tells whether audio is muted. The `audio` property holds one of three strings: `''`, `'computer'` or `'phone'`.

```javascript
const users = client.getAllUser();

users.forEach(user => {
  user.userId      // Unique user ID
  user.displayName // User's display name
  user.bVideoOn    // Boolean - is video enabled?
  user.muted       // Boolean - is audio muted?
  user.audio       // '' | 'computer' | 'phone'
});
```